**Q: I assume Rakuten just adopted Claude Code without looking at other AI coding tools. True?**

No, Rakuten evaluated existing AI coding tools, and Anthropic's Rakuten case study says the evaluation revealed a consistent problem. Most of the tools required constant human guidance, and most couldn't navigate complex codebases written in multiple programming languages. According to the case study, Claude Code solved both issues and delivered autonomous development at enterprise scale. One test it cites involved vLLM, an open-source library with 12.5 million lines of code in several languages, where Claude Code worked for seven hours with only occasional guidance from a Rakuten engineer.